**Retrospective: an eval set generated from the system prompt alone**

*What was done.* A team wanted to measure a Claude-powered assistant that answers questions about recipes. One engineer read the app's system prompt and generated the eval inputs directly from it, without looking at a single real request.

*What came out.* The inputs were simplistic, which is the usual result when synthesis has nothing real to anchor on. The lead developer then had to steer them into shape case by case, an effort that costs more than writing the cases would have.

*What was skipped.* Synthesis from the codebase ranks last of four input sources by fidelity, that is, by closeness to real usage. The order is production transcripts or logs, then bug reports and support tickets, then examples written by hand, then synthesized inputs. The rule is to take the first one that is available and that the app's owner is comfortable using. Nobody had asked whether transcripts sat in Datadog, a database, S3 or a logging endpoint. Nobody had opened the support channel either, though the requests that users complained about are often the best cases an eval can have.

*What to do when the first two sources are unavailable.*

- Ask the developer for five to ten examples from memory. These lean toward what is memorable to that person and away from what is frequent, so they start the set without completing it.
- Before synthesizing, hold three to five real examples and one sentence on what makes a case hard in this domain.
- Read the tool descriptions, docs and tests along with the system prompt, and generate variations of the real examples.
- Tell the owner plainly that synthesized inputs have the lowest fidelity.